"What did Priya's team decide last month about the warehouse move, apart from the budget?" asks a logistics coordinator. That sentence carries several kinds of information, and the search-strategy skill in Anthropic's enterprise-search plugin tells Claude to pull out five kinds of components before building any searches.

Keywords are the core terms that must appear in results, here "warehouse move". Entities are people, projects, teams and tools, such as Priya's team, and the skill says to use the memory system if one is available. Intent signals are decision words, status words and temporal markers, like "decide". Constraints cover time ranges, source hints and author filters, so "last month" is one. Negations are things to exclude, which in this question means the budget. This extraction is the second of the skill's three decomposition steps.